**Claude Desktop shows `Remote setup failed` for my SSH session. I figured my key was wrong and have regenerated it twice. Still the same thing. Why?**

Your key isn't what this message is about. `Remote setup failed` means the SSH login worked, and the failure came afterward: Claude Desktop couldn't copy Claude Code to `~/.claude/remote/` on the remote machine, or couldn't start it there.

Three other messages mean the same thing: `Setup didn’t finish`, `Couldn’t set up Claude Code on <host>`, and `Claude Code won’t start on <host>`. To read the full error, select **View details** on the error card. Look for a code in square brackets, since `[CLI_UNRESPONSIVE]` and `[LINE_NOT_RUN]` each have their own fix. For any other message, check the remote machine requirements for Desktop's SSH sessions.